**Making stalled work show up on its own**

Whether a task has gone stale is a judgment call unless someone puts a number on it. A digest request that asks for whatever "hasn't been touched in three days" removes that judgment, because stalled items appear once they cross the threshold and nobody has to decide they look old. When scheduling a project digest through Claude Tag in Slack, write that kind of numeric cutoff into the message sent to `@Claude`.